The beta header on Claude Tag API calls must carry `experimental-claude-tag-2026-10-21`, and this holds for every request. The API manages Claude Tag, which is Claude working as a teammate in Slack, and is available to Claude Enterprise organizations only. Developers who use the SDK or the `ant` CLI don't set the value themselves, because both tools send it automatically.